**Drafting a runbook for on-call: a session with workflow runs hit its budget, and someone may also have interrupted it. What's the recovery order?**

For Claude Managed Agents (beta), use two steps in this order:

1. Change or remove the budget with a session update. Removal is permanent for that session.
2. If an interrupt paused any run, send a `user.message` asking the agent to continue its runs.

The events show which runs need step 2. After the update is accepted, each run that the budget paused gets a `workflow_run.status_running` event. A run paused by an interrupt stays paused and gets no such event, even when the interrupt was sent while the session was at its cap. The order matters because `user.message` is rejected with a 400 error while the session is at its budget.